**Q: To save context in Claude Code, I broke my huge CLAUDE.md into five smaller files and pulled them in with `@path` imports. Did that fix it?**

It made things tidier, but context use didn't go down. Imported files load together with the CLAUDE.md that imports them, so Claude still receives all five.

Two changes do reduce the load. First, move instructions that concern only part of the codebase into path-scoped rules, which are rules files with `paths:` frontmatter that load only when Claude works with matching files. Second, cut anything that Claude doesn't need in every session. Imports remain fine for organizing whatever is left. Each path-scoped rules file has its own per-file size limit, and Claude gets only the start of a file that exceeds it.